An organization that connected a Slack Enterprise Grid may find fewer workspaces in its audit output than the Grid contains. Looking in claude.ai is the way to account for the missing ones. They are Grid workspaces that aren't set up, and List Slack Workspaces in the Claude Tag API (beta, for Claude Enterprise organizations only) doesn't return them. Reading further pages of the list doesn't surface them.